**`autoModeEnabled` set to `false`**

`autoModeEnabled` is the key for Claude Desktop's **Allow Auto mode** setting. With the value `false`, Claude Desktop removes Auto mode from both tabs. On an LLM gateway deployment, after Claude Code's built-in safety check ends on February 16, 2027, this also keeps Code sessions from sending review requests to the model provider, once each user quits and reopens Claude Desktop. Sessions in the Claude tab stop sending those requests only if **Server-side Auto mode checks** is off as well.